**Code review: a runbook step that sets ZDR mode on only one Bedrock endpoint**

A platform team has accepted the Platform Zero Data Retention terms and opted an AWS account in to zero data retention (ZDR) for its eligible end customers. The account calls Claude models on both Amazon Bedrock endpoints, `bedrock-runtime` and `bedrock-mantle`, and it doesn't serve Claude Fable. The proposed runbook has one command and one note:

```bash
aws bedrock put-account-data-retention --mode none --region us-east-1
# Then email customers that ZDR is active
```

**Comment 1: The command is right but incomplete.** It sets the retention mode to `none`, which blocks models that would store requests or responses, for `bedrock-runtime`. The `bedrock-mantle` endpoint has a setting of its own. Add a step that sends the request found under "Set account-wide data retention in a specific Region" in AWS's data retention guide, using the mode `none`.

**Comment 2: Projects are missing.** On `bedrock-mantle`, a project's own mode wins over the account's mode. The runbook needs to update every project that has one, or those projects keep their present setting.

**Comment 3: One region isn't necessarily enough.** The retention step applies to each AWS region that the team uses.

**Comment 4: The email comes too early.** The final stage starts with asking the Anthropic account team to confirm that ZDR is on. After that, the team moves eligible end customers' traffic to the account, with each customer's user profile ID in the request body. Telling end customers that ZDR applies has to wait until then.